**My expression analysis turned up a long list of interesting genes, and I can't tell which ones everybody already knows about. Can Claude help sort old news from new?**

Yes. As a follow-up to the gene expression analysis, Claude can search PubMed and separate findings that are well documented in the literature from novel discoveries, which helps you spot the most promising avenues for further research. Access to research databases comes through connectors. For pediatric liver data, you might ask Claude to look at the extracellular matrix (ECM) and remodeling proteins, find citations for the well-understood matrix proteins in pediatric liver, and flag ECM components that have no currently known function in developmental or pediatric liver.